**Can a browser use result include a `document` block like my other tools do?**

*I regularly return documents from custom tools on the Claude API and planned to do the same for computer use and browser use.*

No, results for members of those two toolsets are more restricted. An ordinary `tool_result` can hold `text`, `image`, `document` or `search_result` blocks, but one answering a computer use or browser use member is limited to `text` and `image` blocks. Browser use gets one addition: its results may include a single `browser_state` block. The browser toolset's tab-management members are a special case, since they return that `browser_state` block and nothing else.